**`memory_subject` in the commerce-agents merchant agent**

`memory_subject`, found in `merchant_agent/executor.py`, is where the reference merchant agent in Anthropic's anthropics/commerce-agents repository sets the key for its memory. That key is `merchant_id`. The merchant agent works with an operator inside the back office of a store, property, subscriber base or venue, and what it remembers is filed under that merchant's id. In the repository, the short path `merchant_agent/` stands for `merchant-agent/core/merchant_agent/`, so the full location is:

```
merchant-agent/core/merchant_agent/executor.py
```